**"Frequent Reconnections": resource and rate limit checks**

"Frequent Reconnections" is the troubleshooting entry in the partner-built Zoom plugin's RTMS Bot guide for a Real-Time Media Streams (RTMS) bot that reconnects multiple times and then gives up. After its advice on raising `reconnect_max_attempts` and `reconnect_base_delay_ms`, the entry adds two investigations. It recommends monitoring server resources, specifically CPU, memory and network. It also recommends checking for rate limiting, which it links to too many connection attempts.